Once a project tag key is archived, values can no longer be added to it, and the only things allowed for a project's value under that key are removing it or sending it back unchanged. If an eligible Claude Enterprise organization tries anyway to add a value through the beta Add Project Tag Value endpoint of the Claude Admin API, the response is a `400` carrying the error code `tag_key_archived`.